A freelance web developer works alone and has no colleague to look over her changes before she hands them to a client. She read that Claude can comment on GitHub pull requests, then learned that this feature, Code Review, needs a Team or Enterprise plan, and she has neither.

She can still get a review. Claude Code has a command for it that works on any plan. In her Claude Code session she runs it on her branch:

```
/code-review
```

The two options differ in how they begin. Code Review has to be turned on by an Owner or Claude Ship admin of a Claude organization and then reviews pull requests on GitHub. The `/code-review` command is something she starts herself, and it runs in her own Claude Code session.